The developer of an internal ticketing bot for a game studio wants it to pull in the cases that Anthropic sends for review and post the team's answers back. He assumes he must request separate read and write permissions.

No request is needed. On Claude Platform, a Console Admin API key created while the Safety Cases API (beta, part of the Compliance API) is available to the organization gets two scopes automatically:

| Scope | What it allows |
| --- | --- |
| `read:compliance_review_cases` | List and read Safety Cases and Safety Notices. |
| `write:compliance_review_cases` | Respond to a Safety Case. |

A Safety Case is what Anthropic sends for the team to investigate and respond to within 7 calendar days. The bot's fetching step relies on the read scope and its answering step relies on the write scope, so one key covers both jobs.